**A skill's hook is missing from `/hooks`**

*I put a hook in my skill's frontmatter, started Claude Code, and `/hooks` doesn't list it. Did I write it wrong?*

Not necessarily. The `/hooks` menu in Claude Code leaves out hooks from any skill that hasn't been invoked in the current session. Invoke the skill yourself, or ask Claude to invoke it, and then run `/hooks` a second time.

Should the hook still be absent after the skill has been invoked, look for another cause. Two possibilities are frontmatter that didn't parse and one of the limits that apply to skill hooks.